# Claude Models on Google Cloud (Anthropic managed) in TypeScript

Claude Models on Google Cloud (Anthropic managed) is the first-party Claude API served through Google Cloud. TypeScript programs reach it with the `@anthropic-ai/google-cloud-sdk` package, which exposes the full Anthropic API surface and proves the caller's identity with a Google bearer token.

Anthropic publishes more than one TypeScript package, and each corresponds to a different endpoint:

| Endpoint | Package |
| --- | --- |
| Claude Models on Google Cloud (Anthropic managed) | `@anthropic-ai/google-cloud-sdk` |
| Direct Claude API at api.anthropic.com | `@anthropic-ai/sdk` |
| `:rawPredict` publisher-model API | `@anthropic-ai/vertex-sdk` |

The endpoint therefore decides the dependency. A program that targets the Anthropic-managed offering on Google Cloud adds the package from npm:

```bash
npm install @anthropic-ai/google-cloud-sdk
```

Its client class is `AnthropicGoogleCloud`. The program below constructs one with a Google Cloud (GCP) project id and a workspace id, then sends a single user message to `claude-haiku-5-5`:

```ts
import { AnthropicGoogleCloud } from '@anthropic-ai/google-cloud-sdk';

const client = new AnthropicGoogleCloud({
  project: 'my-gcp-project',
  workspaceId: 'wrkspc_...',
});

const message = await client.messages.create({
  model: 'claude-haiku-5-5',
  max_tokens: 1024,
  messages: [{ role: 'user', content: 'Hello, Claude!' }],
});

console.log(message.content);
```

The call to `client.messages.create` takes the model name, a `max_tokens` value and the list of messages. It returns a promise, and the reply is found in the `content` field of the resolved message.